The review-reputation skill's example report, from Anthropic's small-business plugin, keeps ratings from different review sites apart. For the sample business Okonkwo Mechanical over Apr 28 to Jul 27, 2026, it gives Google as 4.3 from 34 reviews and Yelp as 4.0 across 11 visible reviews. It does not combine them into one figure, and it explains why: "These are separate populations and are not averaged together."